Finance analyst Aisha tracks how many Claude seats of each kind her engineering firm holds. Her reconciliation script just crashed on an empty quantity, and she is tempted to replace every empty value with zero.

That would reverse the meaning. Seat quota changes reach her through the Compliance API activity feed, `GET /v1/compliance/activities`, as `subscription_item_quotas` entries in the `updates` of a `claude_organization_settings_updated` activity. `current_value` maps each seat type to its quantity immediately after the change, and `previous_value` holds the same mapping from immediately before. A null quantity inside the map means that item is unlimited or unmetered. The whole map is also optional and may itself be null. Her Python fix, where `update` is one such entry:

```python
for seat_type, qty in (update.get("current_value") or {}).items():
    print(seat_type, "unlimited/unmetered" if qty is None else qty)
```